No Claude Platform SDK has calls for the legacy endpoints that report usage and cost, so a reporting job that depends on them issues curl requests. Confirm platform availability first, since `https://platform.claude.com/docs/en/manage-claude/usage-cost-api.md` states which platforms offer them. The endpoints in question are `cost_report` and `usage_report`, which make up the legacy Usage & Cost Reports.